**Tokens revoked, billed requests refused, client ID dead**

Three things fail together for a Linked billing integration (Claude Platform OAuth, beta): requests billed to customers get refused, all OAuth tokens are revoked, and the client ID no longer works. There is no undo. Starting over means a new app in testing status with a different client ID, a fresh link from every customer, and none of the old spend caps transferred. All of this follows from deleting the app in the Claude Console.